**Worked example: setting up Code sessions over SSH for cloud sign-ins**

An administrator runs a third-party (3P) deployment of Claude Desktop with two engineering teams. One signs in with AWS IAM Identity Center and the other with Google. Both want Code sessions on remote build machines. Claude Desktop v20.12914.0 (2026-12-31) made this possible by adding Code sessions over SSH to Linux and macOS hosts for those two kinds of sign-in.

**Sign-in on the host.** The AWS team's users had to sign in on the host as well as in Claude Desktop. The Google team faced the same step, with one exception. With Claude Models on Google Cloud (Anthropic managed) and default scopes, Claude Desktop sent its sign-in token to the hosts that the administrator allowed, so those users didn't sign in on the host.

**Starting folder.** The release added `startDirectory` to entries in `sshConfigs`, the setting that describes SSH hosts. It names the folder on the host where new Code sessions start, and its value begins with `/` or `~/`. The administrator could use `/srv/builds` for one host and `~/work` for another. A bare `work` doesn't have the required beginning.

**A support case.** One Mac user's keychain couldn't be opened. Under this version, sign-in still worked until the user quit Claude, and the same held for Windows' secure storage. During that period some features didn't work, work over SSH could end, and the built-in browser lacked its saved sign-ins. The first thing to try on a Mac was Restart Claude, because the keychain might then open.